**Does one cache setting cover every Claude Code request?**

*I put `promptCacheTtl` in my settings.json ages ago and figured that handled subagents too. A teammate says it doesn't. Who's right?*

Your teammate is. `promptCacheTtl` handles the main conversation, and `subagentPromptCacheTtl` picks up the requests it leaves out: subagents, workflows, and background or helper requests such as session titles. To choose a prompt cache lifetime for every request Claude Code makes, set both keys. They can hold different values:

```json
{
  "promptCacheTtl": "1h",
  "subagentPromptCacheTtl": "5m"
}
```

With this settings.json, the main conversation is cached for an hour while subagents stay on five minutes. Both keys need Claude Code v2.1.242 or later, and cache writes cost more at `"1h"` than at `"5m"`.